**"Must have data retention enabled": error reference**

The Claude API sends this `invalid_request_error`, with status 400, when the data retention configuration doesn't meet the requirement of the requested Covered Model:

```json
{
  "type": "error",
  "error": {
    "type": "invalid_request_error",
    "message": "In order to access this model, your organization or workspace must have data retention enabled."
  }
}
```

A Covered Model requires 30-day retention unless the organization qualifies to use it with zero data retention. The 400 form applies to Claude Fable 5.2, 5.1 and 5 and to Claude Opus 5.6. Claude Mythos 5.2, 5.1 and 5 are Covered Models too, but they return a 404 `not_found_error` in the same situation.